"Our quality score last month was fine, so that's our starting point," says the developer of a coffee roastery's wholesale ordering assistant on Claude Fable 5.2. The assistant rewrites earlier turns, and some of last month's scoring runs ended in 400 errors.

Those errors matter. Claude Fable 5.2 enforces the preserved-thinking check, which rejects a replayed `thinking` block when the `system` prompt, `tools` or earlier messages differ from what produced it. An existing eval score for the current harness is a clean baseline only if the runs behind it got no 400s from this check. The developer goes through the run logs for such errors before relying on the number.

Where a score exists, it is written down before any fix, beside the two baseline figures: the share of conversations with at least one break, and the turn at which each first breaks.